**Q: Most of our wait on the Claude API is the model writing long replies. Should we jump straight to Fast mode?**

Cut output tokens first. Specify an output shape, use structured outputs, and ask for no commentary between tool calls. Faster output is the second step, and it comes with a trade: Fast mode costs more, and the alternative is changing the model.

Shortening has risks of its own. An output shape can cut content that the task needs. In an agent, shorter replies change what happens next, so the effect reaches beyond the single response. Run the whole eval on a change like this to confirm that quality held across the task.